**We use Claude Desktop through a third-party provider, not Claude accounts. SSH is off for us, so adding `sshHostAllowlist` can only lock it down further, right?**

No, it can do the opposite. With a third-party provider, Claude Desktop's SSH sessions, which run Claude Code on a remote machine, are off by default. Setting the `sshHostAllowlist` key can turn them on. A change meant as a restriction could therefore enable a feature that your users didn't have before.

The usual SSH administration steps for users' computers are written for people who sign in to Claude Desktop with a Claude account. Since your users don't, read the third-party SSH guide before you deploy any settings key.